Month-end reconciliation at a Zoom distributor falls to Wei, who wants a nightly job to pull the full list of billing paperwork, open the detail of particular invoices and save PDF copies. He expects to request a separate permission for each of those steps.

One is enough for these endpoints. The Zoom plugin's granular scopes reference, kept in Anthropic's knowledge-work-plugins repository, lists all three Zoom Commerce billing endpoints under a single OAuth scope (a named permission):

```
zoom_commerce:read:billing_documents:admin
```

The reference pairs it with getting the PDF document for a billing document ID, getting all billing documents for a distributor or a reseller, and getting detailed information about a specific invoice for a distributor or a reseller. Wei's listing, detail and PDF steps therefore share that one read scope.